# Two teams, one target: Haiku 5.5 and Sonnet 4.5 services move to Claude Sonnet 5.6

A company runs two Messages API agents. The ticket-routing agent uses Claude Haiku 5.5, and the reporting agent uses Claude Sonnet 4.5. Both teams want Claude Sonnet 5.6, and both need to revise their system prompts and tools as part of the migration.

**What they share.** Claude Sonnet 5.6 runs a prefix check: a thinking block sent back to the API must have an unchanged system prompt, tool set and message history before it. Each team makes its conversations append-only before switching, because working code is no guarantee. Claude Sonnet 4.5 doesn't run the check, and Claude Haiku 5.5 might accept the same request that fails on Claude Sonnet 5.6.

Both teams also notice their status lines disappearing. Their current models return progress updates, the notes written between tool calls, in `text` blocks. Claude Sonnet 5.6 places any update longer than a sentence or two in a `thinking` block, which has no text unless `display` is set.

**Where the routing team is restricted.** The check also covers thinking blocks that Claude Haiku 5.5 produced, and the same holds for Claude Sonnet 5.5. The team applies its new prompt and tools only in new conversations. A running conversation that needs an edit, or already has one, either finishes on Claude Haiku 5.5 or has its failing blocks dropped.

**Where the reporting team has freedom.** Coming from Claude Sonnet 4.5, it can change the prompt and tools at the moment of the switch, as can teams on Sonnet 5, Sonnet 4.6, Sonnet 4 or Haiku 4.5. One exception applies: if a conversation already holds blocks from a model with preserved thinking, the team must also drop the failing blocks.